**`truncated: true` on an MCP push stream**

`truncated: true` in a `notifications/events/active` message signals a gap, meaning that events were skipped, on an `events/stream` push stream in the Model Context Protocol Events extension (SEP-3415, created 2026-10-05). One cause is a cursor, the opaque position marker that a client resumes from, that fell outside the upstream's retention window. A gap is not an error. The server sends a fresh `notifications/events/active` with the flag set and a new cursor, then continues delivering.